When Claude Sonnet 5.5 checks in too early on coding tasks and effort has to stay at `low` or `medium`, two system prompt paragraphs help. Expect longer, costlier sessions as a result, and keep any existing rules on risky or irreversible actions, which this text doesn't replace. The first paragraph keeps the model going, and the second has it stop and report without extras:

```text
Keep working until everything the user asked for is done, and only stop to ask when you can't go on without the user or before a risky step.

When the work the user asked for is done and checked, stop and report. Don't add features, tests, files, docs, or refactors that weren't asked for. If you think one would help, mention it at the end instead of doing it.
```